An automation specialist's liquid handler log mixes ordinary configuration, such as the kind of device, with the manufacturer's own labels for probes, pods and labware. He needs a home for both in Allotrope Simple Model (ASM) output. The instrument-data-to-allotrope skill, in the bio-research plugin of anthropics/knowledge-work-plugins, separates them in its Field Classification Guide. Standard instrument settings go in the `device control aggregate document`, which records how the instrument operated; examples include `device type`, `detector wavelength setting` and `flow rate`. Vendor-specific settings have no standard ASM term, so they go in the `custom information document`. The guide's example places that document inside a `device control document`:

```json
"device control document": [{
  "device type": "liquid handler",
  "custom information document": {
    "probe": "2",
    "pod": "Pod1",
    "source labware name": "Inducer",
    "destination labware name": "GRP1"
  }
}]
```